**Lecture notes: four controls over what an agent does and what it costs**

Claude Managed Agents (beta) runs the agent loop for the developer, yet several controls stay in the developer's hands. They act at different moments.

**At definition time: tools.** An agent is a reusable, versioned configuration, and specific tools are enabled per agent. In the Python SDK, this `tools` value for `client.beta.agents.create` enables the prebuilt toolset without its web tools:

```python
tools=[
    {
        "type": "agent_toolset_20260401",
        "configs": [
            {"name": "web_search", "enabled": False},
            {"name": "web_fetch", "enabled": False},
        ],
    },
]
```

**At provisioning time: the environment.** The environment configuration determines how the sandbox is built, including networking and sandbox settings. Bash commands, file writes and other tool calls run in that sandbox. Web search and web fetch are the exceptions that run outside it, although under `limited` networking the `allowed_hosts` list governs them too, and they return nothing when no hosts are listed.

**At run time: events and approval.** The session event stream lets an application handle events and steer the agent mid-run. For human approval, the assistant-ui spreadsheet analyst quickstart (`managed-agents/assistant-ui` in `anthropics/claude-quickstarts`) places an inline Allow/Deny gate in front of each bash command, so the user decides before it executes.

**Across many questions: a knowledge wiki.** When people repeatedly query the same documents, the quickstart in `managed-agents/knowledge-wiki` shows a cheaper design. The corpus is distilled once into a knowledge wiki, and repeated questions are then answered from the wiki at a fraction of the cost.